An engineer on a screenplay-editing tool logs "reasoning intact" as soon as the Claude API returns a summary of the early scenes. That log line proves nothing.

The tool uses on-demand compaction (beta header `compact-2026-09-04`) on Claude Fable 5.1 and keeps recent turns after the compaction block. This model has preserved thinking, so it checks resent thinking blocks against the conversation that produced them. The compaction response, however, doesn't report whether the thinking in kept turns still holds.

The answer arrives one step later, on the first request after the swap, which sends the block and the kept turns together. Move the check there. Set `thinking.block_binding.prefix_mismatch_behavior` to `"error"`, adding the `thinking-binding-controls-2026-08-01` beta header. A 200 with an empty `input_transformations` array means the thinking held, and a 400 saying the block is bound to a different conversation means a block failed.